**Balancing quality, speed and spend on Claude Fable 5.1**

If latency and cost are higher than a task warrants on Claude Fable 5.1, or it is unclear how hard the model should work, one setting is the main lever. Begin with its default value, `high`. Then run your own evaluations at `low` and `medium` below it and at `xhigh` and `max` above it, and compare the results. The setting being varied is the effort level.